**Q: I switched our Claude for Microsoft 365 manifest to keyless Foundry sign-in, so everyone stopped using the API key as soon as it rolled out, didn't they?**

Not necessarily. Keyless sign-in has each user authenticate to Microsoft Foundry with a Microsoft Entra ID token, but the change does not move existing connections. Anyone who connected with the API key before you made the switch keeps that connection, and the Claude Office add-in goes on sending the stored key until that user logs out. These users need to log out and sign in again after the updated manifest reaches them. Warn them beforehand that logging out deletes saved Claude for Outlook conversations and writing style.